An animated explainer, a simulation, or a 3D scene can each be produced as code written by a model. A related need is reasoning about how the physical parts of an object fit and operate with one another. On Claude Platform, both are among the new capabilities of Claude Opus 5.6, which builds those three kinds of output by writing the code for them.